A graduate student in economics is deciding whether to add a live-web connector to Claude for her thesis research. She wants to know how many separate functions come with it and what they are called. The Nimble connector, listed in the Claude marketplace for real-time web search and extraction, provides 18 tools. Five of them fall outside its two larger families:

```
nimble_search
nimble_extract
nimble_extract_async
nimble_map
nimble_task_results
```

The other thirteen are four crawl tools, whose names begin with `nimble_crawl_`, and nine agent tools, such as `nimble_agents_list` and `nimble_agents_run`. Extraction appears under two names, `nimble_extract` and `nimble_extract_async`. Every one of the 18 names starts with `nimble_`.